If a Claude Managed Agents agent should have the agent toolset but no web fetch, a Go program adds one per-tool entry when it creates the agent through the beta SDK. The entry marks the tool as disabled with `Enabled: anthropic.Bool(false)` and is placed in the toolset's `Configs`, a slice of `anthropic.BetaManagedAgentsAgentToolConfigParamsUnion`. The variant that targets web fetch is `OfWebFetch`, which takes a `*anthropic.BetaManagedAgentsWebFetchToolConfigParams`.

```go
noFetch := anthropic.BetaManagedAgentsAgentToolConfigParamsUnion{
    OfWebFetch: &anthropic.BetaManagedAgentsWebFetchToolConfigParams{Enabled: anthropic.Bool(false)},
}
toolset := &anthropic.BetaManagedAgentsAgentToolset20260401Params{
    Configs: []anthropic.BetaManagedAgentsAgentToolConfigParamsUnion{noFetch},
}
```